A study bot for a cryptography course fields questions about primes, and its author wants the size of a follow-up request whose history includes Claude's reasoning. In the Python SDK, `client.messages.count_tokens` accepts a `thinking` parameter, and an earlier assistant turn can be a content list holding a `thinking` block (fields `thinking` and `signature`) and a `text` block:

```python
import anthropic

client = anthropic.Anthropic()

response = client.messages.count_tokens(
    model="claude-opus-5-6",
    thinking={"type": "adaptive"},
    messages=[
        {
            "role": "user",
            "content": "Are there an infinite number of prime numbers such that n mod 4 == 3?",
        },
        {
            "role": "assistant",
            "content": [
                {
                    "type": "thinking",
                    "thinking": "This is a nice number theory question. Let's think about it step by step...",
                    "signature": "EuYBCkQYAiJAgCs1le6/Pol5Z4/JMomVOouGrWdhYNsH3ukzUECbB6iWrSQtsQuRHJID6lWV...",
                },
                {
                    "type": "text",
                    "text": "Yes, there are infinitely many prime numbers p such that p mod 4 = 3...",
                },
            ],
        },
        {"role": "user", "content": "Can you write a formal proof?"},
    ],
)

print(response.json())
```

The output looks like `{ "input_tokens": 88 }`, an estimate. Previous-turn thinking counts on models that keep all prior turns and is stripped on models that keep only the last turn.